A hotel booking assistant changes reservations through a function that lives in the hotel's own backend. The developer's handler executes that function every single time the agent asks for it, and she wonders whether something should be checked first.

In Claude Managed Agents, such a function is a custom tool, and the session emits `agent.custom_tool_use` when the agent invokes one. The event carries `evaluated_permission`. The client reads that field to see whether to run the call and send a result, so the event's arrival alone is not the instruction to execute.

When the call is to be run, the backend executes the reservation function and reports the outcome with a `user.custom_tool_result` event, sent via `POST /v1/sessions/{id}/events`. Built-in tools and MCP tools are reported separately, as `agent.tool_use` and `agent.mcp_tool_use`.